# Worked example: verifying a Claude Desktop pilot laptop for Claude for Government

An administrator has pushed a configuration profile and then Claude Desktop to a pilot laptop, profile first so that the first launch would open on the Claude for Government sign-in screen. The management console reports the profile as delivered.

**First launch.** Only the claude.ai sign-in appears, which means the configuration did not reach the app. The expected screen offers **Sign in with your organization**, with the claude.ai option hidden when the profile sets `disableDeploymentModeChooser` to true. The app's configuration window is also still editable. On a device that received the profile it should be read-only, with a banner saying that the organization manages the configuration, so no recognized key arrived, whatever the console says.

**Diagnosis.** She opens **Help**, then **Troubleshooting**, then **Generate Diagnostic Report**, and clicks **Export to file**. In the `.zip` she looks for `managed-config.txt`, which names where configuration was read from, gives each key's configured or default value with secrets redacted, and lists anything unparsable under `Parse errors`. A report without that file means that no configuration reached the app.

**Correction.** She finds misspelled key names in the profile and redeploys it. Because the app reads managed configuration at launch, she quits it fully, menu bar or system tray included, and reopens it.

**Sign-in.** As a provisioned test user she sends a message. Claude replies, and the model picker shows the models of that user's seat tier. The products on offer match the user's product availability settings, and the organization-managed connectors are present. A short banner message set on the tenant Config page runs across the top of the app, which confirms per-user delivery. Had sign-in worked with none of these settings arriving, she would have re-checked the configured address.